On a laptop, the deploy command for a knitting-pattern helper asks a yes-or-no question and then updates the agent. Moved into an unattended build job, the same command changes nothing and ends with:

```text
cannot ask for confirmation without a terminal; re-run with --yes to apply, or --dry-run to see the plan only
```

This is `ant apply`, the `ant` CLI command that creates and updates Claude API resources from files, reporting that it ran non-interactively. It normally prints a plan and waits for approval. With no terminal, it prints the plan and stops there.

The developer picks a flag by intent. `--yes` applies without asking for confirmation and is required to apply when there's no terminal. `--dry-run` prints the plan and exits without applying.

```bash
ant apply --yes .      # make the changes
ant apply --dry-run .  # view the plan only
```